**Q: I sign in to Claude Code through the Enterprise Admin Console and get the "gateway or proxy" reason for Code Mode. How do I tell whether it's fixable on my side?**

Run `/status` and look at `API provider`. With an Enterprise Admin Console sign-in, that field decides how to handle `it isn't offered yet through a gateway or proxy`.

If it shows a provider that Code Mode's requirements rule out, such as `Microsoft Foundry` or `Amazon Bedrock (Mantle)`, turn off Code Mode to stop seeing the line.

For any other provider, use the regular gateway fix. Turn off Code Mode if your administrator set up the gateway, you need it, or you use Claude for Government. Otherwise, remove the gateway's settings and key and connect directly. Code Mode is the experimental feature in which Claude writes JavaScript to make its tool calls.